**A memory's `path`**

`path` is a read-only string on items returned by `anthropic_beta_bedrock_memories`, the Anthropic Terraform provider's data source for listing a memory store. It gives the memory's hierarchical path within the store, for example `/projects/foo/notes.md`. A path always starts with `/`, is case-sensitive, is unique within a store, and has a maximum length of 1,024 bytes.